**Sampling in the Model Context Protocol (MCP)**

Sampling is a feature of the Model Context Protocol (MCP) that gives an MCP server access to a language model such as Claude by way of a connected MCP client. A server that uses sampling does not call Claude directly. It asks the client to make that call on its behalf. In effect the server says to the client, "Could you call Claude for me?", and the client contacts the model and hands back what it generated.